**NetworkPolicy and node ports for Claude Managed Agents sandboxes**

NetworkPolicy cannot prevent a Claude Managed Agents sandbox on Kubernetes from connecting to the ports its node listens on. Those ports expose the kubelet, which asks for credentials, and sshd. The larger concern is node agents placed by DaemonSets, which usually tolerate the sandbox pool's taint and often listen without authentication. On GKE the nodes' boot is not under your control and Dataplane V2 leaves every node's ports reachable, so keep DaemonSets with unauthenticated agents off the cluster or off the sandbox pool.